**Q: Our gateway's model name still includes an older model's ID, though it now serves a newer model. Claude Code auto mode checks sometimes fail on subagent results. Would v2.1.347 fix it?**

Skip v2.1.347 and go to Claude Code v2.1.348 or later. When a gateway or Microsoft Foundry model name contains the ID of an older model than the one it serves, auto mode's server-side checks on versions before v2.1.347 can fail in two places: tool calls that a hook changed, and work that a subagent returns. That matches what you're seeing. Version v2.1.347 isn't the one to install, because it can fail behind some gateways.